Signing a person out of Claude while keeping them in a Claude Enterprise organization became possible with a single API call in a beta release dated Nov 5, 2026. Anthropic's Claude changelog listed it under the title "Sign a member out of Claude by API". The feature is a new Admin API endpoint, the member's sign_out endpoint, which ends that member's sessions and trusted devices but leaves their membership in place.